An engineer builds an inspection assistant for a furniture workshop on the Claude API. Each request repeats a reference photo of a finished chair, several functions that Claude can call, and a large result returned by an earlier parts lookup. Little of this is ordinary message text, so he doubts that Claude's work on it can be reused.

Prompt caching is not limited to text blocks. A cache breakpoint, the field `cache_control` set to `{"type": "ephemeral"}`, can also be added to:

- system prompts
- tool definitions
- image blocks
- tool use and tool result blocks

He can therefore mark the image block with the chair photo, the last tool definition, or the tool result block from the parts lookup. Claude caches the work up to and including each breakpoint, and one request can hold up to four breakpoints in total.